Checking from a terminal which files a Claude Managed Agents (beta) session holds needs no SDK code. Two values are required: the session's ID and the Managed Agents beta name, without which filtering by session is not available. The `ant` CLI accepts them as `--scope-id` and `--beta` on its `beta:files list` command:

```
ant beta:files list --scope-id <session_id> --beta managed-agents-2026-04-01
```